**I store security posture snapshots for several orgs. Does the response say when the checks ran and which org it's for, or do I need to add that myself?**

The response already has both, at the top level beside `controls`. From `GET /v1/compliance/organizations/{organization_id}/security_posture` in the Compliance API, `evaluated_at` is a string in date-time format giving the time at which every control was evaluated, and `organization_id` is a string holding the organization's UUID.

```json
"evaluated_at": "2025-03-12T18:22:41.123456Z",
"organization_id": "a1b2c3d4-e5f6-4789-a012-3456789abcde"
```

One timestamp covers all controls in the response, and controls are evaluated at the time of the request. It is separate from `attested_at`, which sits inside a control's attestation and records when that attestation was made.